Sometimes a small question comes up in the middle of a Claude Code task, and you want an answer without putting it into the main conversation or spending space in the context window, which is the total text the model can hold at one time. Claude Code has a built-in command for exactly this kind of quick aside: type `/btw`.